Marta runs a research pipeline in which a main agent hands chapters to helper agents. To find each helper's log afterwards, she lists a folder and guesses by timestamp.

The Python Agent SDK (`claude-agent-sdk`) gives her the path directly. A hook is an async callback registered for an event, and a hook for the `SubagentStop` event receives a `SubagentStopHookInput`. This type extends `BaseHookInput` with five required fields: `hook_event_name` (always `"SubagentStop"`), `stop_hook_active`, `agent_id` (the subagent's unique identifier), `agent_transcript_path` (the path to the subagent's transcript file) and `agent_type`. The inherited `transcript_path` is a separate field that points to the session transcript.

```python
from typing import Any
from claude_agent_sdk import ClaudeAgentOptions, HookMatcher, HookContext


async def record_subagent(
    input_data: dict[str, Any], tool_use_id: str | None, context: HookContext
) -> dict[str, Any]:
    print(input_data["agent_id"], input_data["agent_type"],
          input_data["agent_transcript_path"])
    return {}


options = ClaudeAgentOptions(
    hooks={"SubagentStop": [HookMatcher(hooks=[record_subagent])]}
)
```